Marta pastes a bug report into her Claude project's main conversation and gets no reply. A second message goes unanswered too, and she starts to think she'll have to rebuild the project from scratch.

There is a control for this symptom. In Projects, in public beta on Pro, Max, Ultra, Team and Enterprise plans, the project conversation is where you send work and where Claude starts a thread for each task. **Restart Claude** restarts the project conversation when Claude stops responding there.

Marta opens **Project settings**, either from **Settings** in the project's sidebar menu or from the gear in the project header, at claude.ai/code or in the desktop app. She goes to the Advanced section and uses **Restart Claude**. The same section holds **Pause**, which does a different job: it interrupts the conversation and running cloud threads and blocks new work until resumed.